**Judge responses that fail to parse**

An eval judge typically returns a score along with a short explanation, and unescaped quotes in that explanation can break free-text JSON. Asking in prose for "only JSON" hits this failure frequently enough to affect an eval of a Claude app. Giving the call a JSON schema makes parsing deterministic, on the condition that the response's `stop_reason` is `end_turn`. The Claude API feature for this is structured outputs, set through `output_config.format`.